**Keeping a security agent read-only**

An agent that hunts for bugs in someone's source tree can do the job without running shell commands or changing files. The Claude Cookbook vulnerability detection agent withholds `Bash`, `Write` and `Edit` from its bug-finding step, leaving it the tools for reading and searching code. In the Python Claude Agent SDK, two options passed to `ClaudeAgentOptions` express this arrangement:

```python
allowed_tools=["Read", "Grep", "Glob"],
disallowed_tools=["Bash"],
```

`Write` and `Edit` are absent from `allowed_tools`, while `Bash` is named explicitly in `disallowed_tools`.